**Q: How far does the calendar integration in Claude for iOS go? I need free-slot lookup, repeating events, and edits to meetings that other people sent me.**

The first two are covered, and the third has a limit. With calendar access, which Claude requests if you haven't granted it, Claude in the iOS app reads your calendar and identifies free slots. Try "When am I free this week for a 30-minute meeting?"

It also schedules meetings and creates events by preparing the details and adding them to your calendar. Recurring events work too: "Add a weekly team standup every Monday at 9 AM."

The ability to edit an event depends on your ownership of that event, so don't count on changing meetings that someone else owns. The calendar integration is supported on all Claude plans.